`"cache_control": {"type": "ephemeral"}` is placed on the text block of the user message in the Claude Cookbook's agentic search harness for the Messages API. There it turns on prompt caching for the whole request, so the server-side tool loop, the run of tool iterations inside one API call, caches between iterations. The Python harness builds the message this way, with `USER_PROMPT_TEMPLATE` as its question wrapper:

```python
messages = [{
    "role": "user",
    "content": [{
        "type": "text",
        "text": USER_PROMPT_TEMPLATE.format(question=question),
        "cache_control": {"type": "ephemeral"},
    }],
}]
```